An edit to `tools` invalidates the thinking blocks already present in a Claude API conversation's history. For the advisor tool (beta), which lets an executor model consult an advisor model, two kinds of change count as such an edit. One is removing the tool. The other is changing its `model`, `max_uses`, `max_tokens` or `caching`. When the executor model is one that runs the prefix check, the request that follows the edit can receive a 400 error.